A ferry operator runs its timetable tools for Claude from two ports. Each port has a main machine with its own root certificate, plus a spare machine added later. Port A's certificate ends in spring, port B's in autumn, and no slot is free for a third.

This Claude Enterprise MCP tunnel is at its limit of two certificate authorities (CAs), so one install has to go. Choose the install whose CA expired or expires first, here port A, and remove the hosts that were added to it before removing the install itself.

When to bring port A back depends on port B's CA. If it needs no replacement, add port A again and stop there. If it does need replacing, add port A only after the procedure's last step, because port A's new CA would take the room that the procedure needs.